Multi-step code changes, refactors and reviews of pull requests are the tasks that one Claude marketplace listing says engineering teams handle by pairing a coding agent with Claude models. That same listing claims the work remains tied to the team's own codebase, environments and approved models. The agent it describes is Kilo by Anaconda.